Three different model names turn up when a developer searches the repository of a wedding planning app. The guest list helper uses one, the vendor email drafter uses another, and a forgotten seating chart script uses a third. All are older Haiku models, and she wants to know what each becomes.

On the Claude API, all three become `claude-haiku-5-5`, the ID for Claude Haiku 5.5:

| Old ID | Model | New ID |
|---|---|---|
| `claude-3-haiku-20240307` | Claude Haiku 3 | `claude-haiku-5-5` |
| `claude-3-5-haiku-20241022` | Claude Haiku 3.5 | `claude-haiku-5-5` |
| `claude-3-5-haiku-latest` | Claude Haiku 3.5 (alias) | `claude-haiku-5-5` |

The alias needs replacing too: it names Claude Haiku 3.5, which is retired along with Claude Haiku 3. After editing the `model` field in each Messages API request, she still has the other migration changes to make, such as removing sampling parameters and assistant prefills.